**Can I append new rows to a log file that's already in Claude's Files API? It grows daily, so I'm also wondering how big it can get.**

Appending isn't available, since a file cannot be modified or renamed after upload. To get the new rows in, upload the updated version as a new file, switch your requests to its `file_id`, and delete the old one with `DELETE /v1/files/{file_id}`. Deletion can't be undone, so confirm the new upload first. On size, each file may be at most 500 MB, and total storage is limited to 1 TB for each organization. That total is an organization-wide figure, so old versions you leave in place share the same allowance.